An agent that behaves incorrectly is seldom repaired by adding another sentence to its system prompt; a clearer skill or a better tool result is usually what fixes it. That is the position Anthropic's single-agent-loop-kit takes for a single agent that many teams add to. From it follows the rule the kit gives for shrinking the system prompt in Step 5, Upkeep, which is stated in three words: "Delete by default."